**Q: Half of what matters about our codebase lives in two senior engineers' heads, and the rest is scattered over a wiki. How do we get Claude Code to work from that knowledge?**

Put it in a CLAUDE.md file. That file exists for this situation: knowledge that used to sit in people's heads and on wikis gets written down in one place that the agent reads at the start of every session.

Two habits make it work. First, the whole team maintains the file, so it doesn't depend on one owner. Second, the team iterates on it whenever a mistake is made, so the content changes as you learn what Claude needs to be told. Cover what a new joiner would need: conventions, commands, architecture, and frequent mistakes.